**Q: I just commented `@claude review` on my pull request. How can I tell it was picked up, and should I comment again if it's slow?**

Look for a check run named **Claude Code Review** on the GitHub pull request. The title **Code review queued...** confirms that Code Review, Claude's managed review service, accepted your request. The title changes to **Code review in progress...** when the review starts.

Hold off on a second comment while one is underway: if a review is already running on the pull request's latest commit, wait for it to finish before you request another. If no check run appears, confirm that you posted a new top-level comment on an open pull request and have write, maintain, or admin permission on the repository.